**An old blog post about the `anthropic` crate uses types I can't find anywhere in the Claude API's Rust SDK. Did Anthropic rewrite the whole library?**

Check which version the post covered. Releases of the `anthropic` crate numbered 0.0.x are a community crate with a different interface. Anthropic's official Rust SDK begins at version 0.1.0, so code written against 0.0.x was never written for it, and its types won't line up with the official ones.

A tutorial written for the official SDK can also go stale. The SDK is in beta, which means a minor release, such as the step from 0.1 to 0.2, may change its interface. When sample code doesn't compile, compare the version it targets with the version in your `Cargo.toml`.